**Which channel handles billing for Claude in Microsoft Foundry, and how often is usage metered?**

Billing goes through the Azure Marketplace, and metering is hourly. Your Claude usage is expressed in Claude Consumption Units (CCUs), and the resulting charges land on your Azure bill. Keep the two time scales apart: usage is measured every hour, whereas the invoice is issued monthly in arrears. Costs are managed through your Azure subscription. The CCU price, the mechanics of the conversion and the per-model token rates are published on Anthropic's Claude in Microsoft Foundry pricing page.